**Q: I'm new to this. If someone asks my app "What's the weather like in Tokyo?" and Claude hasn't been shown a weather tool, what is supposed to happen?**

The client-side tool search pattern in the Claude Cookbook recipe "Tool search with embeddings" (November 24, 2025) intends three steps. First, Claude calls `tool_search`, a tool whose job is finding other tools, to look for weather tools. Second, your Python code runs a semantic search, and Claude receives the weather tool definitions in the tool result. Third, Claude uses one of the discovered tools.

Returning definitions in tool results depends on the beta header `anthropic-beta: advanced-tool-use-2025-11-20`. These steps are the intended flow. In the recipe's recorded Tokyo run, in a notebook configured for `claude-sonnet-5-5`, Claude called `get_weather` directly without searching first.